A travel agency adds another Kubernetes cluster to the MCP tunnel in Claude Enterprise that serves its booking tools. Setup stops with a 400, and the log contains `maximum of 2 non-archived certificates`.

A tunnel holds at most two certificate authorities (CAs), so the new one has no room. An Owner revokes an unused certificate, working with the person who runs the tunnel stack to identify it.

The choice has immediate effects. Once a CA is revoked, requests fail at once on every install that still relies on it, and they keep failing until an Owner adds that CA again or it is replaced.

After making room, the team runs setup again. If they already removed the install whose setup failed, they add the cluster again instead. A tool call through the tunnel confirms the fix.